Once a class implementing `IZoomSDKShareSource` exists, sharing from it in a Zoom meeting takes three steps, per the Zoom plugin's guide for the Windows Meeting SDK in anthropics/knowledge-work-plugins. First, ask the meeting service for its share controller, an `IMeetingShareController*`. Second, create an instance of the share source. Third, pass that instance to the controller's `StartShareWithPreviewEnabled` method.

```cpp
// Get share helper
IMeetingShareController* shareCtrl = meetingService->GetMeetingShareController();
// Create share source
ZoomSDKShareSource* shareSource = new ZoomSDKShareSource();
// Start sharing with your source
shareCtrl->StartShareWithPreviewEnabled(shareSource);
```